**New admin here. One of the connectors from claude.ai gives Claude tools that I don't want developers using in Claude Desktop's Code tab. Where do I block them?**

Use your organization's connector tool controls. That is how an administrator blocks a claude.ai connector's tools in Claude Desktop's local sessions, which run on the user's own machine, and in SSH sessions, which run Claude Code on a remote machine with the desktop app as the interface. Connectors link Claude to external tools such as GitHub, Slack, and Linear.

This answer covers local and SSH sessions. For other kinds of session, such as cloud or Cowork, check separately which settings govern connectors there.